An Enterprise Admin Console organization sign-in makes Claude Code depend on reaching Anthropic at startup. Claude Code downloads the organization's console settings from Anthropic each time it starts, and while the developer is signed in, it doesn't start if that download can't reach Anthropic. This holds even though model requests go to the organization's own provider or gateway, because Claude Code contacts Anthropic for the sign-in and for the settings.